**Do I need to trim a truncated last block from `content` myself?**

*I've always treated the last content block as suspect when Claude runs out of output tokens. Now that I've turned on the Resumable Messages beta, does my cleanup step still have a job for non-streaming responses?*

It has nothing to trim there. When a Resumable Messages response on the Claude API stops at `max_tokens` or at the server timeout, its `content` field holds only the blocks that finished. The unfinished block appears in a separate field, `incomplete_content`.

What your code does need is a guard against an empty list. If the response paused before any block completed, for instance partway through a long first block, `content` has no items, so reading its first or last element will find nothing.